**Q: I assumed the applying-brand-guidelines skill in claude-cookbooks just describes the look loosely, like "use blue and a clean font." Is that right?**

No. The example skill defines its sample brand, Acme Corporation, in exact values. Colors are hex codes, most with RGB values, each tied to a use: Acme Blue #0066CC (RGB: 0, 102, 204) for headers and primary buttons, Success Green #28A745 for positive metrics, Warning Amber #FFC107 for cautions and Error Red #DC3545 for negative values. The font family comes with fallbacks: Segoe UI, system-ui, -apple-system, sans-serif. A hierarchy gives H1, H2, H3, body and caption a point size, weight and color; H1, for example, is 32pt, bold, Acme Blue. The logo goes top-left on the first page or slide, 120px wide, with at least 20px of clear space on all sides.